**Why one leak can call for several responses on a research preview MCP tunnel**

The leak response for some Claude Enterprise MCP tunnels is cumulative. When a research preview tunnel's page says "Use connect tokens for this tunnel" or displays a **Beta token**, responders consider three cases and carry out every one that matches.

The first case is the Beta token itself. An Owner rotates it and contacts the Anthropic account team.

The second case covers a Tunnels API key, a cluster, a host or an Owner's account, and it begins with revoking the active Tunnels API keys. This case shows how the responses overlap. If a key could have leaked, the first case is triggered for every tunnel: each Beta token counts as exposed, so an Owner rotates it, the tunnel clients that use it disconnect, and the account team is contacted. A tunnel whose banner says "This is a beta tunnel" takes a different path in that same response. It follows the beta tunnel steps, which include removing the custom connectors that point at its domain and archiving it, and the archive is permanent. A check of each tunnel follows.

The third case collects whatever remains, such as a connect token or a setup token found where others can read it. Here the responder first asks whether a compromise case applies. If one does, the procedure for a compromised MCP tunnel is the one to follow. If none does, the standard leaked-token steps apply, and they begin with an Owner revoking the token on the tunnel's page.